**Avoiding lost calls when modeling in Fusion**

Some behaviors of the Fusion connector lose calls or plant foreign geometry, so Claude for Manufacturing's rfq-to-quote skill sets conditions for building from a drawing. Calls are kept under about 25 seconds, and the Design workspace has to be active for each one. Scripts define `run(context)` and print whatever they need returned, while inspections are sent with `readOnly: true`. No file-only path exists, which means Fusion must be open with the document active. These are the key rules for geometry path C2, and the fuller reference is `design-space-explore/reference/cad-adapter.md`.